**How `jsonschema` tags become a tool's input schema**

`jsonschema` tags, attached to the fields of a Go struct, are what the Anthropic Go SDK reads to generate a tool's input schema for its beta tool runner. An input schema describes the arguments that Claude can pass to a tool. In the struct below, the tag marks the `city` field as required and gives it the description "The city name". The generation is automatic, so no separate schema is written.

```go
type GetWeatherInput struct {
    City string `json:"city" jsonschema:"required,description=The city name"`
}
```